**Q: On older Claude models I set `budget_tokens` to control reasoning. Is that still the way to do it on Claude Sonnet 4.6?**

That mode is deprecated on Claude Sonnet 4.6. What you were using is called extended thinking, the manual `budget_tokens` mode from earlier models. Claude Sonnet 4.6 supports adaptive thinking, where the model decides for itself how much to think. Your control over it is the effort parameter, which steers that decision and defaults to `high` for Claude Sonnet 4.6 on the Claude API. For new code against this model, use adaptive thinking and adjust effort in place of setting a manual token budget.